A property manager has a tenant handbook in Word that she wrote two years ago and now needs updated. Her IT contractor asks what tool Claude would use to change a file that already exists, and whether it can cope with an unusual edit.

For editing an existing Word document, the docx skill in Anthropic's claude-agent-sdk-demos repository uses the Document library, a Python library for manipulating OOXML, the XML format inside `.docx` files. The library automatically handles infrastructure setup and provides methods for changing the document. It works at two levels. Common operations go through its high-level methods. For complex scenarios, it gives direct access to the underlying DOM, the document's tree of XML elements. Its API is documented in the skill's `ooxml.md`, which Claude must read completely before editing.